An agent that knows how many tokens it has can ration them, and that rationing is where per-task savings come from. The Claude API control built on this idea is the task budget, a beta feature that needs streaming and works only on some current models. Because Claude treats the number as guidance and nothing forces a stop, a run can go past it. Comparing real token use with the budget across representative tasks shows whether the model is adhering.